**Extending a selection past the visible screen**

A selection that needs to cover more than the screen shows can be grown from the keyboard: when it hits the bottom or top edge, `Shift+↓` or `Shift+↑` scrolls the view. To take in the rest of the current line, use `Shift+End`, or `Shift+Home` to reach back to its start. These shortcuts, like `Shift` with any arrow key, need text already selected and apply in fullscreen rendering (research preview) in the Claude Code CLI.